Claude for Small Business, Anthropic's package of connectors and ready-to-run workflows, covers seven tools. They are Intuit QuickBooks, PayPal, HubSpot, Canva, Docusign, Google Workspace, and Microsoft 365. The Claude changelog described these as tools that small businesses already depend on, and summed up the setup as "One toggle" that puts Claude to work in them.